**Q: Stuck between two bad options: keep every tool result and blow the context window, or clear them and Claude forgets what step 5 returned by step 80. Is there a third?**

Yes. Combine context editing (a beta feature of the Claude API that clears content such as old tool results from the conversation) with the memory tool. The pairing is meant for long workflows that would exceed the context window while Claude still needs details from old tool results.

Claude can write those details to memory files, then look them up after the original results are cleared. During a job that edits many files, for instance, Claude can keep a summary of the changes it has completed. Enable both features in the same request.